To get landing page copy or other marketing text checked for risky claims with Anthropic's claude-for-legal product-legal plugin, a user supplies the material in one of two forms: pasted directly, or named by its file path. Either form goes after the slash command for the plugin's claims review skill, which combines the plugin name and the skill name:

```
/product-legal:marketing-claims-review
```